An attorney newly hired to supervise a civil rights clinic wants to know what her students will bring her when they begin on an issue with AI help, so that she can review it quickly.

The research-start skill in the legal-clinic plugin of Anthropic's claude-for-legal repository sets out a template for its research roadmap. Under the title come the jurisdiction and the practice area, then these headings in order:

1. Seed documents to read first, meaning the clinic's own uploaded materials that match the issue, or a note that none match
2. Statutory starting points (UNVERIFIED), listed with VERIFY flags
3. Case law areas to investigate, which are areas and not cases
4. Administrative / regulatory sources, if applicable
5. Secondary sources (for framework, not citation)
6. Search terms
7. Uncertainty flags, for everywhere the roadmap is unsure

Everything listed is a lead that the student must verify.